**Q: Escalated `/math-proof:siege` wave: how many queries can go off the main target?**

At most two. From round ESC_ROUND on, while no complete written proof or refutation of the goal is in hand, the math-proof plugin's siege skill sends the rest of the wave to the missing statement, the one step the judge's chain to the goal still lacks. The two exceptions may go to routes the main line does not descend from, meaning routes recorded as 'set aside, not refuted'. At most one of them may instead check a single PROVED step that the chain rests on and that no separate query has yet checked. These are written as attempt queries, with 'kind: attempt' as the first line.